**Three headline variants from one call?**

*My copywriting script sets `n=3` and shows all the options. I figured Claude's OpenAI-compatible endpoint would do the same thing.*

It won't. In Anthropic's OpenAI SDK compatibility layer, the `choices[]` array always has a length of 1, so each request yields one completion. The request side matches: `n` must be exactly 1, and any other value returns a 400 error. To collect several completions, send several requests. This Python example uses an `OpenAI` client pointed at `https://api.anthropic.com/v1/`:

```python
headlines = []
for _ in range(3):
    response = client.chat.completions.create(
        model="claude-sonnet-5-6",
        messages=[{"role": "user", "content": "Write a headline for a bike sale."}],
    )
    headlines.append(response.choices[0].message.content)
```